# Briefing: The Zoom Plugin's Contact Center Lifecycle Guide

**What it is.** "Contact Center App Lifecycle and Context Switching" is a use-case guide in the Zoom plugin, which sits in the `partner-built` folder of the GitHub repository anthropics/knowledge-work-plugins. The plugin helps Claude users plan, build, and debug Zoom integrations.

**What it is for.** The guide describes how to build a Zoom Contact Center app that keeps an agent's in-progress work intact when the agent switches from one engagement to another.

**Skills it draws on.** Three plugin skills are named. Two of them, `contact-center` and `zoom-apps-sdk`, are listed without conditions. The third, `zoom-oauth`, is needed if the app requires backend identity mapping.

**How the recommended pattern opens.** The pattern has six steps, and the first three concern the app's connection to engagement information. The developer first configures the SDK with engagement capabilities. The app then queries the initial context and status. After that it subscribes to engagement context change events and status change events. The query covers the situation at startup, while the subscriptions cover changes that come later. The remaining three steps deal with storing, loading and clearing state for each engagement.

**Where the implementation detail is.** The guide points to three files for implementation reference, given as paths relative to the guide itself:

- `../../contact-center/web/examples/app-context-and-state.md`
- `../../contact-center/concepts/architecture-and-lifecycle.md`
- `../../contact-center/RUNBOOK.md`